**Slow consumer on a `claude -p` stream. Does Claude Code exit before I've read everything?**

It waits, but only for a limited time. When your program reads the `--output-format stream-json` output of Claude Code's non-interactive mode slowly, output queues up. Before exiting, Claude Code gives that queued output up to 30 seconds to drain.

Thirty seconds is the upper limit of the wait, so don't design a reader that can fall further behind than that at the end of a run. If your program does lengthy work for each event, one approach is to read lines promptly into your own buffer and process them separately.